Controller sales at a gaming accessories webshop fell by a fifth, and nobody noticed for days. The developer has been asked for something that flags trouble daily and can say what caused a swing.

The merchant agent in Claude for commerce, an open-source blueprint for commerce agents on Claude, does both jobs. Its daily digest presents what needs attention, including low stock, slow movers, and order exceptions. Asked about performance, it explains why a metric moved, which segment drove the move, and how the pace compares with a comparable period.

The agent also has an optional analysis delegate for running queries. Those queries are read-only, and they run under a time and size budget. The developer connects the shop's analytics and inventory systems through the merchant agent's backend interface, then decides whether to include the delegate.